How large is the job of testing a wrapper around Zoom's room connector calls? A QA analyst has to estimate this for sprint planning. The Zoom plugin's reference for the Zoom Conference Room Connector (CRC) API, in Anthropic's knowledge-work-plugins repository, gives the counts: 20 endpoint operations, spread over 9 path templates and 5 tags. A tag is the group under which operations are listed. Api Connector is the largest tag with 7 operations. Cisco/Polycom Rooms and Room Template have 5 each, Account has 2, and Participant has 1. Operations outnumber path templates because several methods can share a path; `/crc/api_connectors/{connectorId}`, for instance, takes GET, PATCH and DELETE. One test case per operation would give her 20.